After upgrading the Zoom iOS Meeting SDK, a developer is advised to confirm again that category and protocol methods remain available. Flows involving the background and audio interruptions should also be tested again with each upgrade. This advice is listed among the compatibility practices in the iOS versioning and compatibility reference of the Zoom plugin, a partner-built Claude plugin kept in the anthropics/knowledge-work-plugins repository.